**Reset memory and sessions that were already open**

**Reset memory** in Claude Desktop on third-party (3P) deletes Claude's notes on the device, but sessions that users started earlier keep whatever Claude had already read from those notes. Claude can save that content again if the user turns memory back on. Older versions leave more room: before Claude Desktop 20.24353.0, a turn that is under way can save a new note until it ends, and before 19.9903.0, Claude can also save new notes when users continue those earlier sessions.